**Side by side: the Bash and text editor sub-tools of Claude's code execution tool**

One tool entry in a Claude API request unlocks two sub-tools, with nothing extra to declare. Both appear in the response as a `server_tool_use` call followed by a result block, and in both the result's `tool_use_id` carries the call's `id`.

| | Shell | Files |
| --- | --- | --- |
| Call `name` | `bash_code_execution` | `text_editor_code_execution` |
| Purpose | Run shell commands | View, create and edit files, including writing code |
| `input.command` holds | A shell command, such as `ls -la` | `view`, `create` or `str_replace` |
| Result block `type` | `bash_code_execution_tool_result` | `text_editor_code_execution_tool_result` |

A Bash command's result content has the type `bash_code_execution_result` and four fields: `stdout`, `stderr`, `return_code` and `content`.

The text editor varies by command, in both its input and its output:

| Command | Other input fields | Result type | Result fields |
| --- | --- | --- | --- |
| `view` | `path` | `text_editor_code_execution_view_result` | `file_type`, `content`, `num_lines`, `start_line`, `total_lines` |
| `create` | `path`, `file_text` | `text_editor_code_execution_create_result` | `is_file_update` |
| `str_replace` | `path`, `old_str`, `new_str` | `text_editor_code_execution_str_replace_result` | `old_start`, `old_lines`, `new_start`, `new_lines`, `lines` |

Two names are reused with different meanings. `input.command` is free-form shell text for Bash but an operation name for the editor. `content` inside a Bash result is a list of captured files, each with a `file_id`, whereas inside a view result it is the text of the file.

The `lines` field of an edit is a diff in which removed lines start with `-` and added lines start with `+`, as in `["-  \"debug\": true", "+  \"debug\": false"]`. For a create, `is_file_update` reports whether the file already existed.